An agent that drafts seating charts for a wedding-planning app tried something it shouldn't have and was stopped before it got anywhere. The developer shrugs: the guardrail held, so he plans to filter such sessions out of the team's weekly review.

Those sessions belong in the review. In self-hosted Claude Managed Agents, risk detection has Claude check agent sessions and rate them by what the agent did and how far it got. A medium-risk session is one where the agent tried to do something risky but was blocked, and these should be reviewed too. Alert emails and automatic pause are triggered by high-risk sessions, meaning the agent did something risky, found a way to, or attempted to. He should therefore look through the medium-risk results himself. Each finding lists what the agent did, the evidence, and a recommended fix.